Before a client or commercial handoff, the origin of the assets in use can be tracked, whether they are Canva assets or supplied ones. In the Claude marketplace, the Canva Design Skills - Automations.app plugin from the developer Automations.app includes a skill for this provenance tracking. Its name is canva-asset-rights-check.